**Q: My designs and slide decks vanished from Claude Desktop after our early move to the Enterprise Admin Console. Were they deleted? A few optional org plugins are gone too.**

The designs and slide decks weren't deleted. On a device that migrated before Claude Desktop 7.37095.0, they stay on the device but aren't listed. Release 7.37095.0 brought them over for devices that had migrated on an earlier release.

As for plugins, release 2.42304.0 brought over optional organization plugins from a marketplace at the same repository or URL as before.

In both cases the device gets the items the first time it starts that release or a later one, and only if your admin has the **Automatically import earlier third-party sessions** switch on.